**Error codes of Get File Metadata**

Get File Metadata (`GET /v1/files/{file_id}`) in the Claude API lists four specific error codes: `claude_code_key_creator_not_member`, `cmek_key_disabled`, `cmek_key_network_blocked` and `organization_on_hold`. All four come with HTTP status 400. They are not the only possible failures, because this endpoint, like any method of the Claude API, can also return the general HTTP errors.